External verification was the most commonly reported practice in Anthropic's study of how 129 Claude Academy participants check Claude's work. Of those interviewed, 51% described comparing Claude's output with something external: source documents, official docs, their own data, another person, or another AI. Among the checkers, 10% combined several independent checks. Reading the output through without any outside validation was the minority practice, particularly when the task was technical.